**Isn't the whole Batches API under the beta namespace?** *I've been assuming every Claude batch call in Java has to go through `client.beta()`.*

No. The Claude Java SDK offers two client paths for the Message Batches API, and which one you use depends on the batch's contents:

- `client.messages().batches()` handles ordinary batches, including `create`, `retrieve`, `resultsStreaming`, `cancel` and `list`.
- `client.beta().messages().batches()` is the path for a batch that needs a beta feature.

A plain summarization batch on Claude Opus 5.6 can use the first path. A batch that adds the beta `output-300k-2026-03-24`, which raises the `max_tokens` cap to 300,000 on supported models (not Claude Opus 5.6 or Claude Sonnet 5.6), needs the second. Import the params classes that match whichever path you pick.